Claude Home Screen widgets require iOS 26.4 or later, or Android 12 or later, according to Anthropic's December 14, 2026 announcement of the beta. Getting started takes two steps: update the Claude app, then ask Claude to make a Home Screen widget. Anthropic's Help Center has articles with more information for iOS and for Android.